**Q: I linked the project that calls Claude. The EFS bucket will live in a second project. Surely that one can stay unlinked, since it never talks to the model?**

It has to be linked as well. Enterprise Frontier Safeguards (EFS, in beta) on Claude models on Google Cloud (Google managed) lets your buckets and optional encryption key sit either in the calling project or in a different one, but every project you use must be linked in the Verification Portal.

Each project that will hold a bucket or a key also needs three services turned on:

```bash
gcloud services enable \
  storage.googleapis.com cloudkms.googleapis.com iam.googleapis.com \
  --project=BUCKET_PROJECT_ID
```

Run it once per such project. Check your signed-in organization before linking, because you can't unlink a project yourself.